**Knowing whether a skill really works**

Trying a new skill on one prompt and seeing a decent answer leaves open how it behaves on differently worded requests, on boundary conditions, or compared with an agent that has no skill. In Agent Skills, the way to settle those doubts is to run structured evaluations, or evals. Repeating them as the skill changes gives the author steady feedback for systematic improvement, a practice called eval-driven iteration.